The limits available for a Claude API task form three pairs, each made of a stop (enforced outside the model and hidden from it) and a signal (visible to the model, not enforced).

| Unit | Stop | Signal |
|---|---|---|
| Tokens | `max_tokens`, for one response | A task budget, across the loop |
| Calls | A cap on calls per task | A last-call message |
| Seconds | A task timeout | The elapsed time shown to the model |